**`tool_addition` refers to a tool; it does not redefine one**

`tool_addition` belongs to the Claude API beta `mid-conversation-tool-changes-2026-07-01` and works by reference. For that reason it has no way to say "the same tool, now with a different description". A connector whose tool list differs after a reconnect likewise has no natural append-only form, meaning one that adds to the conversation without changing anything already sent. The limit matters on models with preserved thinking, such as Claude Fable 5.2, where altering earlier tool definitions invalidates replayed thinking blocks.